The efficiency-first approach is one of two general ways to pick a starting model on Claude Platform. It has four steps:

1. Start the implementation with Claude Haiku 5.5.
2. Test the use case thoroughly.
3. Evaluate whether performance meets the requirements.
4. Upgrade only if a specific capability gap makes it necessary.

Claude Haiku 5.5 comes first because it is a faster, more cost-effective model.